A lab technician named Idris looks after a Mac and a Linux workstation that researchers reach from their laptops. One researcher is moving on, and Idris wants to see which of her processes came from her AI coding work before he ends anything.

She used Claude Desktop's SSH sessions, which run Claude Code and a helper program, `server`, from `~/.claude/remote/` on the remote machine. On Linux or macOS, Idris logs in as that user and runs:

```bash
pgrep -fl "$HOME/.claude/remote/"
```

The output lists Claude Code and helper processes together, and Claude Code looks different on each system. On the Mac, a Claude Code process shows a path under `ccd-cli/`. On the Linux workstation, it shows a version, such as `2.1.321-3fb3e65`. The command uses `$HOME`, which is why Idris runs it while logged in as the researcher.